**I gave my machine a custom hostname and now the MCP Inspector returns 403, even for the home page. Why?**

You are most likely hitting the `Host` header allow-list. The MCP Inspector v2 backend runs it before every route, `GET /` included, and replies `403` unless the request's `Host` is one of these:

- a loopback name
- an IP literal
- the bind host
- a hostname from `ALLOWED_ORIGINS`
- an entry in `MCP_INSPECTOR_ALLOWED_HOSTS`

The check matters because the served page contains the API token. With it in place, a DNS-rebinding page can't load the Inspector's page and read that token. If your hostname is one you trust, add it to `MCP_INSPECTOR_ALLOWED_HOSTS`.